# Worked Example: A Q1 Reserve Brief From Claude Cowork to Claude for Excel

A reviewer in Claude Academy's example asks Claude, in Claude Cowork, to check a Q1 Personal Auto BI reserve workbook, closing the prompt with "Show me the flags before I touch anything." Claude validates and flags; signing off on the reserves remains the reviewer's job.

The brief that comes back keeps errors apart from real changes and names exact cells.

**Formula issues to fix**
- `Triangles!K47` holds a hard-coded 0.987 development factor where the derived value is 1.024.
- `Roll-forward!E22` pulls from the AY 2022 column when it should show AY 2023 (AY means accident year).
- `BF Method!D38` still uses a tail factor of 1.012, although the input was updated to 1.015.

**Movement to explain**
- IBNR (incurred but not reported) reserves rose $9.6M. Its drivers are real movements that need narrative in the filing and are not formula issues.

Claude for Excel begins a conversation of its own, so the reviewer first asks Claude for a one-paragraph brief with the sheet references and flags, then pastes it into the sidebar with the workbook open:

```
Q1 reserve review — IBNR up $9.6M, ultimate up $6.4M.

Three formula fixes: Triangles!K47 (hard-coded LDF), Roll-forward!E22 (wrong column ref), BF Method!D38 (tail not flowing). Walk me through each, show me the corrected number, then re-run the reserve walk so I can see the clean ultimate.
```

Later requests go to different places. A tail-factor sensitivity runs in Claude for Excel after the workbook is clean, a comparison of link ratios (period-to-period development factors) with NAIC benchmarks returns to the original review conversation, and the methodology change disclosure waits for Claude for Word and locked reserves.